Priya is a student in a health informatics course, building a mock FHIR server for an assignment. Her search puts bare patient records straight into the results list, and she wonders whether each record needs something wrapped around it.

In the search Bundle structure given by the fhir-developer skill of Anthropic's Claude for Healthcare plugin, it does. A Bundle is the resource that holds a page of search results, and its `entry` array lists them. Each item in `entry` has three parts: a `fullUrl` giving the full address of the record, the `resource` itself, and a `search` object set to `{"mode": "match"}`. Priya wraps each of her patient records the way the skill's example does:

```json
{
  "fullUrl": "https://fhir.example.org/Patient/123",
  "resource": { "resourceType": "Patient", "id": "123" },
  "search": { "mode": "match" }
}
```